A regional news site's audience editor, Tomasz, wants to know how his articles show up in Google, including in its AI-generated results. He also worries that a connected tool might alter the site's sitemaps without asking him.

The Claude marketplace listing for Google Search Console by Markifact addresses both points. According to the listing, Markifact's Google Search Console MCP, which the plugin uses to work with Google Search Console, pulls queries, pages, clicks and positions, including AI Overviews and AI Mode results. The listing says that it also inspects URLs for indexing issues and manages sitemaps.

On his second concern, the listing states: "Every change waits for your approval." By Markifact's description, then, a change to a sitemap would be held until Tomasz approves it, and he would get the AI Overviews and AI Mode results along with his other search data.